A consultant's junior colleague types "help me hook up Zoom" into a question router and gets a question back instead of a direct handoff. The consultant wants to know when that happens.

The example `zoom-general` router in the partner-built Zoom plugin, in Anthropic's knowledge-work-plugins repository, fills a `needsClarification` array with follow-up questions in two cases. When the primary skill falls back to `zoom-general`, as it did for this vague prompt, it asks "Do you need SDK embed behavior, API resource automation, or event ingestion?"

The other case is a query that sets both the MCP and REST keyword signals, such as one mentioning "zoom mcp" and "rest api":

```ts
if (signals.mcp && signals.restApi) {
  needsClarification.push('Do you want deterministic REST API automation, AI-agent MCP tooling, or a hybrid of both?');
}
```

In every other case the array stays empty.